`TOOL_RESULT_MAX_CHARS` is set to 8000 in Anthropic's orchestration mode example for the Claude API (Python SDK, `claude-opus-5-6`). It caps the text that the local bash handler returns, so a runaway command cannot flood the context window. The handler joins stdout and stderr, substitutes "(no output)" when nothing was printed, then cuts and marks anything too long:

```python
output = (proc.stdout + proc.stderr).strip() or "(no output)"
if len(output) > TOOL_RESULT_MAX_CHARS:
    output = (
        output[:TOOL_RESULT_MAX_CHARS]
        + f"\n(truncated at {TOOL_RESULT_MAX_CHARS} chars)"
    )
```